**Our partner's site uses a Japanese-script domain, and another host has an underscore in it. Can both go in a Claude Managed Agents web tool list?**

The underscore is fine, while the Japanese name needs converting first. A domain in `allowed_domains` or `blocked_domains` for `web_search` or `web_fetch` is a registrable domain name, or a subdomain of one, written with ASCII letters, digits, hyphens, underscores and dots. An internationalized name contains non-ASCII characters, so supply its Punycode form, the ASCII encoding marked by `xn--`.

While you check the list, look for three other things the API rejects: embedded credentials, whitespace, and any label (a dot-separated part of the name) that begins or ends with a hyphen.